`too_many_requests`, `overloaded` and `execution_time_exceeded` each describe trouble in the advisor sub-inference, the server-side run of the advisor model that the Claude API's advisor tool (beta) performs when the executor model asks for guidance. The first means that the sub-inference was rate-limited. The second means that it hit capacity limits. The third means that it timed out. All three are values of `error_code` in an `advisor_tool_result_error`, and the executor continues without further advice after any of them.